# Troubleshooting: "Agents WG" or "Agents IG" in the MCP community?

**Symptom.** While looking for the Model Context Protocol (MCP) community group on agents, you find the name Agents Interest Group (Agents IG), yet its Discord channel is `#agents-wg` and its GitHub repository is modelcontextprotocol/agents-wg. You may also have notes that describe an "Agents WG" with Tasks in its scope.

**Explanation.** Both names refer to one group at different dates. It received its initial charter on 2026-08-04 as the Agents WG, a Working Group. On 2026-10-16 it was converted to an Interest Group. The channel `#agents-wg` and the repository modelcontextprotocol/agents-wg are the ones that the Interest Group's charter lists, so the `wg` suffix does not mean that you have found the wrong place.

**Related symptom.** You planned to bring a proposal about Tasks to the agents group, based on its earlier scope.

**Explanation.** The 2026-10-16 change also moved the Tasks scope to the Tasks and Events WG. That working group owns Tasks, general event delivery, and callback mechanisms, along with proactive notifications of task status and completion. The Agents IG's part is to provide use cases and requirements to it as input.

**Resolution.**

- Take a question about Tasks, event delivery, callbacks, or task notifications to the Tasks and Events WG.
- Treat `#agents-wg` and modelcontextprotocol/agents-wg as the Agents IG's current resources.
- For the Agents IG's meetings, look at meet.modelcontextprotocol.io, where they are published. The group runs a weekly 30-minute Working Session for technical discussion, research, and proposal review.
- The group's facilitator is Luca Chang of Amazon Web Services, @LucaButBoring on GitHub.